Preserving an unfinished async tool call narrows the recovery choices when a Claude API message thread reaches its compaction trigger and gets no summary. A handwritten summary is out, because the thread built on it would lack the call that upcoming `tool_result` blocks refer to. A resend of the identical request retains the call, and so does passing the whole conversation with `thread` omitted. After safeguards block the summary (`stop_reason` of `"refusal"`), use the second. This applies to the beta `compact_20260112` edit when the `compaction` block's `content` is `null`.